Yuki is debugging a desktop client for the Model Context Protocol (MCP). After a server asks for a missing project code, her client sends only the code, reuses the first message's number, and keeps waiting for a result that never matches.

The Multi Round-Trip Requests (MRTR) flow of the MCP 2026-07-28 specification treats the retry as a new request. It repeats the original request params and adds the requested input. In the specification's example, the exchange runs like this:

```text
Client -> Server: client request (id: 1, request params)
Server -> Client: request for additional input
Client -> Server: client request (id: 2, request params, requested input)
Server -> Client: Result (id: 2, result)
```

The first request ends once the server replies asking for input. Yuki's client should resend the full params with the project code under a fresh id and look for the final result on that id.